**Getting a yes for zero data retention on Amazon Bedrock**

On Amazon Bedrock, two parties can settle whether an organization is eligible for zero data retention with the model: its account team, or AWS. Customers of any cloud provider can put the question to the account team. With no confirmation from Anthropic that the organization is eligible, the rule for cloud provider access is to run the model with 30-day retention. The model that this rule governs is Claude Opus 5.6.